Priya runs IT for an architecture firm and wants to know whether staff mostly have Claude write new files or revise existing ones in Cowork. The List User Activity endpoint breaks this down by tool. It is available to organizations on a Claude Enterprise plan and needs an API key with the `read:analytics` scope.

```
GET /v1/organizations/analytics/users?date=2026-09-14
```

Each member's row has a `cowork_metrics` object with four per-tool fields: `edit_tool_count` for Edit, `multi_edit_tool_count` for MultiEdit, `notebook_edit_tool_count` for NotebookEdit and `write_tool_count` for Write. They count only successful tool calls in Cowork sessions. Any of the four is null while the file-edit metrics are not enabled for the organization, so Priya's report should show null as "not measured" instead of treating it as zero.